**Q: Which FHIR version and terminologies does Anthropic's fhir-developer skill cover?**

The `fhir-developer-skill` in the anthropics/healthcare repository, part of the experimental Claude for Healthcare plugin, covers FHIR R4. It describes R4 resource structures and which fields each resource requires. It lists value sets, meaning the fixed lists of allowed values for fields such as status codes, gender and intent. Its description names four coding systems: LOINC, SNOMED, RxNorm and ICD-10. The skill also covers error handling with OperationOutcome, the resource that an endpoint returns in its response body to describe what went wrong with a request.